**My nightly job needs to write a Claude Managed Agents output file to local disk rather than dump it in the terminal. What does the request look like?**

Request the file's `/content` path and let cURL's `-o` flag write the response to a local file:

```bash
curl "https://api.anthropic.com/v1/files/$FILE_ID/content" \
  -H "x-api-key: $ANTHROPIC_API_KEY" \
  -H "anthropic-version: 2026-10-21" \
  -o downloaded_file.txt
```

Set `$FILE_ID` to the ID of the session file and replace `downloaded_file.txt` with whatever path your job expects. Only the API key and `anthropic-version: 2026-10-21` go on this download. If the job doesn't know the ID yet, it can list the session's files first with `GET /v1/files?scope_id=$SESSION_ID`, a call that also sends `anthropic-beta: managed-agents-2026-04-01`.